**Four Mistaken Beliefs About the Compliance API, Corrected**

**"A second key doubles our throughput."** It does not. The Compliance API allows 600 requests per minute for each parent organization. Every key, every linked organization and every `/v1/compliance/*` endpoint draws from that one allowance, so issuing more keys or splitting work among linked organizations leaves the total unchanged.

**"Staying below 600 requests per minute covers every endpoint."** The remote session endpoints, part of the session transcript endpoints, carry a second request budget on top of the shared limit. A client calling them has two budgets to respect. The local session endpoints are bound only by the shared 600.

**"One minute of indexing lag is a conservative suggestion."** Activities become queryable in the Activity Feed within 1 minute of occurring, and that figure is the documented lag. When a job polls time windows, its upper bound `created_at.lt` belongs at least 1 minute in the past. A bound nearer to the present drops late-indexed activities silently, and the loss is permanent: after the lower bound `created_at.gte` moves beyond them, no later window recovers them. Security posture activities can take longer than 1 minute to become queryable.

**"An event dated before we enabled the Compliance API means a bug."** Ordinary activity from before enablement is never backfilled, but Access Transparency events follow a different rule. For an organization enrolled in Access Transparency, they are recorded even while the Compliance API is off. The feed can therefore legitimately include some that predate the first enablement.